An AWS administrator at a logistics firm manages a Bedrock Knowledge Base of shipping procedures. A colleague proposes writing a preprocessing script from scratch to add explanatory context to the documents, and she would rather start from something ready-made.

The AWS team supplied that code. It accompanies the Claude Cookbook guide "Enhancing RAG with contextual retrieval," published September 13, 2024, and implements a Lambda function that adds context to each document, making Contextual Retrieval easier to use on Amazon Bedrock. Contextual Retrieval is the method of adding relevant context to chunks so that search finds them more accurately. The code is in `contextual-rag-lambda-function`, with the main function in `lambda_function.py`. She deploys the Lambda function first; it can then be chosen as a custom chunking option while configuring the Bedrock Knowledge Base.